`/alts-brief` is the skill in Anthropic's Claude for Financial Advisors plugin that prepares alternative-investments briefs, and it gathers cash-flow detail for every position. The detail covers contributions, distributions, subscriptions, redemptions and the remaining unfunded commitment. The skill also instructs Claude to note which fund holds the largest share of the remaining unfunded commitment, on the reasoning that this fund is the one most likely to generate the next capital call.